**Cheat sheet, please: what can go wrong with `settings.environment_id` when I update a Claude Tag channel or workspace?**

Three settings error codes in the Claude Tag API (beta, Claude Enterprise only) concern that field:

- `environment_not_found`, status `404`: the value names no environment or runner pool that your organization can use there. Correct the setting; the ID in the request path isn't the problem.
- `environment_archived`, status `400`: the environment is archived. Name an active one.
- `runner_pool_restricted`, status `400`: the request would put the channel or workspace on a restricted runner pool or take it off one. An organization owner has to make that change in claude.ai.

You can fix the first two by editing the request, while the third needs an owner.